A data engineer reaches Claude through Google Cloud (Anthropic managed) and already signs in with `gcloud`. She needs the status of a job that reorganizes a memory store and wonders where her project and workspace belong in the request.

That job is a dream, an asynchronous job that reads a memory store and past sessions. On Google Cloud (Anthropic managed), the Get a Dream request goes to `claude.googleapis.com`, with the project and workspace in the URL path ahead of `/invoke/v1/dreams/`. The bearer token comes from `gcloud auth application-default print-access-token`:

```bash
curl https://claude.googleapis.com/v1/projects/$ANTHROPIC_GOOGLE_CLOUD_PROJECT/locations/global/workspaces/$ANTHROPIC_GOOGLE_CLOUD_WORKSPACE_ID/invoke/v1/dreams/$DREAM_ID \
    -H 'anthropic-version: 2026-10-21' \
    -H 'anthropic-beta: dreaming-2026-04-21' \
    -H "Authorization: Bearer $(gcloud auth application-default print-access-token)"
```

She sets `DREAM_ID` to the dream's `drm_...` ID and checks its status, output memory store and token usage. The Dreams API is in research preview; request and response shapes may change without the deprecation period for stable endpoints.